# How to delete External Storage through the Claude API

These steps cover removing External Storage, a bucket from the organization's own cloud account that has been registered through the Claude API's beta organization endpoints.

**1. Find the storage.** List the organization's storage, which arrives newest first, or fetch one entry by its ID.

```
GET /v1/organizations/external_storage
GET /v1/organizations/external_storage/{external_storage_id}
```

**2. Send the delete.**

```
DELETE /v1/organizations/external_storage/{external_storage_id}
```

Removal is immediate for storage that is pending configuration, available, or active but never attached, provided that no Enterprise Frontier Safeguards workspace policy lists it.

**3. Read a 400 if one comes back.** All other storage is answered with a 400 that explains the next step. The beta identifies its error details objects by an `error_code`. Two codes concern deletion: `external_storage_in_use` means the storage is `active` or `draining`, so the delete did not erase it, and `external_storage_in_workspace_policy` means an Enterprise Frontier Safeguards workspace policy lists it as allowed storage. The beta's other codes include `external_storage_not_available`, `grant_required`, `invalid_storage_arn`, `provider_not_allowed`, `storage_already_registered`, `storage_attach_limit_reached` and `storage_capacity_reached`.

**4. Treat `draining` storage with care.** A 400 on storage whose status is `draining` does not prove that nothing happened. The delete may have begun a removal that can't be undone.

**5. Check and finish.** Get the storage again with the single-item `GET` from step 1 and read `status.removal_started`. If it is true, send the same `DELETE` again later to finish the removal.